**Troubleshooting customer access tokens in Claude Platform Linked billing (beta)**

Linked billing gives each linked customer an OAuth access token that bills only that customer. These entries cover problems an operator may meet when using one.

**Usage is billed to me even though I supplied the customer's token.**
Check whether `ANTHROPIC_API_KEY` is set in the process. Two clients send that key in place of the token: the `ant` CLI, and an Anthropic SDK client that takes its token from `ANTHROPIC_AUTH_TOKEN`. Unset the key wherever a customer token is in use. Then check the token lookup. If it returned nothing and the client was built anyway, the SDK might have fallen back to your own credential. Halt before client construction when no token is found.

**The token doesn't work on an endpoint.**
Its reach is limited to `/v1/messages`, `/v1/chat/completions`, `/v1/messages/count_tokens` and the Models endpoints. All other calls use your operator service account. So do requests that you pay for, including those with billable code execution, which can't be charged to a customer.

**Tokens stopped working after a workspace change.**
Requests made with a customer token run in your app's default workspace. If that workspace was archived, every token in it was revoked.

**The code exchange returned no refresh token.**
Confirm that **Offline access** is on for your app and that the customer approved `billing:attribution offline_access`. A customer who approved without `offline_access` can approve again. You don't have to unlink them, because the new approval replaces their connection, the record tying their Claude organization to one of your user profiles.

**A token has leaked.**
Whoever has the access token can bill the customer until it expires. Unlink the customer, then link them again, in that order.